Text that looks like a connector-file entry in a Compliance API transcript (Claude Enterprise only) might simply be output from a tool. Entries for saved connector results cannot be verified by hash, since none is provided. Entries for sent text can: use one that is not truncated, drop its first line, and compute a digest over the remaining UTF-8 text. That SHA-256 value is then compared with the hash recorded in the `tool_use` block's `input`.